**Q: Out of curiosity, are the instructions Anthropic gives Claude Opus 5.6 on the claude.ai website secret? I figured I'd have to coax them out of the model.**

No coaxing is needed, because Anthropic publishes them. Those instructions are called the system prompt, and the one that Claude Opus 5.6 uses on claude.ai and in the Claude apps appears in the Claude Platform release notes, in the part devoted to system prompts. You can read it at https://platform.claude.com/docs/en/release-notes/system-prompts/claude-opus-5-6.

The published text is described specifically as the prompt for claude.ai and the Claude apps. If your goal is writing better prompts of your own for Claude Opus 5.6, Anthropic offers a separate prompting guide for that model.